**Why per-server throttles don't add up**

A legal-research startup runs six backend servers, and each one caps its own calls to Claude Managed Agents (in beta) at the full published rate. A new engineer asks whether six servers together may send six times that amount.

They may not, because the endpoint rate limits apply for each organization, so all six servers draw on the same allowance. The limits are measured in requests per minute and come in two categories:

| Operation | Limit |
| --- | --- |
| Create endpoints (such as agents, sessions, and environments) | 300 requests per minute |
| Read endpoints (such as retrieve, list, and stream) | 1,200 requests per minute |

The fix is to track totals across the fleet, with one count for creates and another for reads. Organization-level spend limits and usage-tier rate limits also apply.